A public library's acquisitions agent runs on Managed Agents, and a volunteer developer arrives with a list of speed-ups she used on another project that called the Claude API directly. Several items on her list have no obvious place in this code.

That is expected. When a Claude application runs on a framework such as the Agent SDK or Managed Agents, the framework sets many of the latency levers, the settings and design choices that affect how long a task takes. Only some remain under the control of the application's own code. The levers available also differ by platform, so a list written for one deployment may not carry over to another.

Her first step is to note which platform and framework the agent uses, then mark which levers the library's code actually controls. Those are the candidates to try and measure.